**Open workflow runs and their two boundary events**

An open run, in Claude Managed Agents (beta), is a workflow run that has been created and has not yet ended. A workflow run is one execution of a program the agent wrote to direct other agents. The open period begins at the `workflow_run.created` event and lasts until the `workflow_run.status_ended` event. The run's state in between doesn't matter: running and idle (paused) runs both count as open.